Choosing between QuickDesign's two surfaces, the CLI path and the MCP path, depends on where the user is working. When that is not clear, the QuickDesign skill has Claude ask the user directly and let the reply settle which surface to call. The wording that the skill supplies is "Are you running this in Claude Code (with the CLI installed) or in claude.ai (web)?"